A refusal's category on Claude Platform works as a pointer to handling advice. Anthropic gives its guidance for dealing with a refusal, meaning a request that a Claude model declined, separately for each category value. A developer therefore reads the category first and then follows the advice written for that value. The per-value guidance appears in Anthropic's "Refusal categories" reference, together with what each value covers.